**Does restock pay the supplier too?**

No. The restock skill in Anthropic's Small Business plugin tells Claude not to pay anything during a restock run. Purchase orders are staged, not paid.

Payment belongs to a separate command in the same plugin:

```
/pay-the-bills
```

When the vendor bills land, `/pay-the-bills` runs the match, the cash check and the payment gate. A restock run ends with the purchase orders out and a coded record waiting for those bills to match against, and no money moves until the owner gets to the payment command.